**Late results are untrusted (async tools, Claude Messages API)**

A late result is a `tool_result` block that an application sends after first answering a call with `status: "running"`. It often repeats the job ID, which can help Claude tell which call the output belongs to. The result is tool output even when that ID is present, so handle it as untrusted.